# Where a grant's pieces live: agent, authorization server and vault

Self-hosted Claude Managed Agents can obtain an OAuth access token for each agent through workload authorization grants, a beta feature. The server signs a grant, a short-lived JWT that identifies the agent, and trades it at the authorization server that protects an MCP server. After the operator has set up the server, the agent's developer configures three places, once for each agent that calls the MCP server.

**The agent definition** says which MCP server to call. The MCP server is declared on the agent, not on the session, with its toolset and its exact URL. The declaration has no `auth` field.

**The authorization server** says who is admitted. It must allow the agent's ID, and the ID of each subagent that calls the MCP server, for this MCP server and scope.

**The vault** holds a credential of type `wag`. Its `scope` is a space-separated list. When the scope is left out, the authorization server's own rules set the access. With Keycloak, the scope must always be set.

```bash
curl -sS --fail-with-body "$ANTHROPIC_BASE_URL/v1/vaults/vlt_011CZkZDLs7fYzm3hXhGLUvx/credentials" \
  -H "x-api-key: $ANTHROPIC_API_KEY" \
  -H "anthropic-version: 2026-10-21" \
  -H "anthropic-beta: managed-agents-2026-04-01,self-hosted-2026-12-01" \
  -H "content-type: application/json" \
  -d '{
    "display_name": "Tickets",
    "auth": {
      "type": "wag",
      "mcp_server_url": "https://mcp.example.com/tickets",
      "scope": "tickets:read"
    }
  }'
```

A deployment that uses single sign-on sends `Authorization: Bearer <token>` in place of the `x-api-key` header. Of the requests involved in giving an agent access, this credential request is the only one that needs the `self-hosted-2026-12-01` beta.